**Which beta header do Managed Agents need?**

*Short one: what header value turns on agent definitions in Claude Managed Agents?*

The required beta header is `managed-agents-2026-04-01`. You need it to use agent configurations, the reusable and versioned resources that hold an agent's model, system prompt, tools, MCP servers and skills, and that sessions reference by ID.

The requirement doesn't depend on which Claude model powers the agent, because agent configurations are in beta on every model. Copy the value exactly, including the date at the end:

```
managed-agents-2026-04-01
```